Eval runs for a wedding seating planner on the Claude API take an hour, so its developer would like to save time by shipping a fix for table sizes, a fix for tone and a fix for misspelled names in the same run.

Eval hill-climbing avoids that. The loop depends on knowing which change produced which effect, so each round tests one hypothesis about why cases fail, in one patch that is kept or reverted whole. Three unrelated fixes are three hypotheses, and any of them that is large enough to measure gets a round to itself.

Bundling has exactly one permitted use, the breadth pass. It combines fixes for gaps that are each too small to measure alone, meaning that each would fall inside the noise floor, the score's chance variation. Saving run time is not such a case.